# Troubleshooting: a RAG search for an ID returns unrelated sections

**Symptom.** A retrieval-augmented generation (RAG) pipeline, which finds relevant document sections for a user's question, is asked about a specific identifier. Some returned sections never mention that identifier.

The Claude Academy course "Building with the Claude API" demonstrates the problem with the incident ID "INC-2023-Q4-011". Semantic search returned the cybersecurity section, which does contain the ID. It also returned a financial analysis section in which the incident does not appear at all.

**Cause.** The pipeline relies on semantic search alone. Semantic search ranks text by conceptual similarity and does not aim at exact term matching. A section can therefore be selected because its meaning seems related to the question, even though the exact string is absent from it. For the same reason, semantic search can miss exact matches that a user needs.

**Fix.** Add lexical search, which is classic text search for exact terms. A popular algorithm for it in RAG systems is BM25, short for Best Match 25. Keep the semantic search in place and arrange the two as a hybrid:

1. Send the user's question to semantic search and to BM25 lexical search in parallel.
2. Collect the results of each search.
3. Merge the two sets of results, which gives better accuracy by drawing on both approaches.

**Where the fix helps most.** Incident numbers are one case of a wider pattern. BM25 performs especially well on IDs, technical terms and specific phrases, so questions built around any of these benefit from the added lexical search.